A student is about to interview a woman who fears being sent back to her home country, and he dreads asking whether she has ever been arrested. The default immigration intake in the client-intake skill of Anthropic's legal-clinic plugin (anthropics/claude-for-legal), used when the clinic has provided no template of its own, includes criminal history but marks it as sensitive, with the instruction to explain why it is being asked.

The rest of the list covers her current status and how she entered; any prior applications, removals, or encounters with the enforcement agencies ICE or CBP; country conditions relevant to any asylum or withholding claim; and family members and their statuses. It closes with timeline urgency: any pending hearings, deadlines, or NTAs (Notices to Appear). The skill is run as `/legal-clinic:client-intake`.